**Looking Up and Acting: Two Sides of the Common Room Connector for Claude**

The capabilities on Common Room's Claude marketplace listing that concern existing accounts and contacts can be compared by whether they retrieve information or do something with it.

| | Looking up | Acting |
|---|---|---|
| Subject | Accounts and contacts | Contacts |
| Tasks | Research, surfacing buying signals, browsing activity history, filtering and sorting contacts | Enrolling, adding, exporting |
| Criteria or destinations | Segment, role, lead score or website visits, for contacts | Sequences, campaigns, call lists or the user's CRM |

On the lookup side, natural language is the interface for account and contact research, for buying signals and for activity history. When the user needs a narrower or ordered set of contacts, the connector filters and sorts them by segment, by role, by lead score or by website visits.

The acting side sends contacts somewhere. They can be enrolled in a sequence or campaign, placed on a call list, or exported to the user's CRM, which is the customer relationship management system. A check follows the action: the user can see the result for every contact.

Seven of the connector's listed tools are these:

```
commonroom_list_action_destinations
commonroom_get_message_drafts
commonroom_enroll_in_sequence
commonroom_push_contacts
commonroom_list_action_logs
commonroom_list_workflows
commonroom_query_analytics
```

Judged by name alone, this group also mixes the two sides. The verbs `list`, `get` and `query` describe retrieval, while `enroll` and `push` describe an action taken on contacts.